After routing a private identity provider's token endpoint through a Claude Enterprise MCP tunnel, an administrator needs evidence that members can get in. That evidence comes from a real attempt: a member signs in, approves access for the MCP server, and looks at the result in claude.ai. A correct OAuth setup leaves the server's connector showing as connected. Any other outcome means that something still needs fixing, and the sign-in troubleshooting entries list symptoms to match against.